Ravi watches software spending for a 40-person product team. The engineers want a model to judge the risk of their pull requests, and he asks two questions before agreeing: what sets off a judgment, and where does the cost land?

The feature is the classifier in Claude Approvals, a public beta for organizations on Team and Enterprise plans. A classifier answers a question about a change, and a rule in `.claude/approvals.yml` names it in order to use the answer. Claude Approvals runs the classifier on a pull request, for example when the pull request opens ready for review and changes a file that the rule matches.

Each run that calls a model is billed to the organization's usage credits. Ravi should also know that a custom classifier listed under a rule's `advisory` key runs and is billed, even though it decides nothing there.